**Migration note: how file handling changes as you change what runs your sandboxes**

A team using self-hosted Claude Managed Agents to generate release notes went through three setups. At each step the code that supplied inputs and collected results had to change, because file transfer follows the kind of sandbox. The working directory mentioned below is the directory where the agent keeps its files.

**Stage 1: a worker the team started.** The team's script copied the changelog into the working directory first and only then sent the message. Once the agent finished, the script read the generated notes from that same directory.

**Stage 2: one container started per session.** Preparation moved ahead of container start. The script staged the session's files in a directory and mounted that directory as the working directory. Collection moved too: the script picked up the notes after the container exited.

**Stage 3: Kubernetes.** The working directory became `/workspace`, and the copy steps went away. The team attached its Git repository to the session and asked the agent to run `git push` when the notes were ready. Having the agent upload the files would also work, and so would the Files API, which can attach files to a session and download its outputs. Docker Compose offers the same choices.

Kubernetes also brought a retention decision. A session's volume there remains until the session ends or until it passes an idle limit that the operator sets, so the team had to decide whether to set one and how long it should be.